Who on a five-person team should be able to fetch the cases that Anthropic sends? The lead developer of a stargazing app faces that question while assigning roles for Claude Models on Google Cloud (Anthropic managed), where the app has one workspace for its sky guide and another for experiments.

Fetching those cases means calling the Safety Cases API, which is in beta on this platform and needs the Compliance API turned on. The caller must hold the IAM permissions for Safety Cases. The role `roles/claude.admin` includes them, so a caller with that role has what the API requires, and so does everyone else who was granted it.

These permissions cover every workspace, the sky guide and the experiments alike. The lead should keep the list of people and services that get them short.